Pelanor designed its FinOps platform to make Claude an expert in each customer's specific cloud environment. According to Anthropic's case study, the platform does more than display billing data: Pelanor maps the relationships between infrastructure costs and business activities. That mapping connects cloud spending to applications, features, teams and even individual users within a customer's environment.